At a hospital supply distributor, a developer is building two tools: a dashboard that reports how Claude is configured across Slack, and a provisioning job that changes that configuration. He wants the dashboard to be unable to modify anything.

The Claude Tag API (beta, Claude Enterprise organizations only), which manages Claude Tag in Slack, separates these abilities by scope. It takes an Enterprise Admin API key with one or both of two scopes:

| Scope | Grants |
| --- | --- |
| `read:claude_tag` | Every `GET` endpoint |
| `write:claude_tag` | Every `POST` and `DELETE` endpoint |

The dashboard gets a key with `read:claude_tag` alone. The provisioning job needs `write:claude_tag`, plus `read:claude_tag` if it also looks resources up. No other scope grants access, so a key that carries neither of these two can't call the API.